**A subagent on the Messages API is one more request**

Olga is writing a grant-screening agent and wants a helper to check one detail of an application without dragging along the main conversation. She has been hunting for a special endpoint to spawn it.

With Claude's Messages API, that helper is a subagent, and a subagent is just another request with its own `messages` array. It sees the context Olga hands it and returns its answer to the main agent. In the Python SDK:

```python
sub_messages = [{"role": "user", "content": f"{application}\n\n{question} Answer in one terse line."}]
m = client.beta.messages.create(model=SUBAGENT_MODEL, max_tokens=8192, messages=sub_messages)
finding = "".join(b.text for b in m.content if b.type == "text")
```

Her code then passes `finding` into the main agent's conversation. Anything the subagent needs, such as the application text, has to be in the request she sends it.